Omar, a QA engineer, has confirmed with his administrator that company policy stops Claude Code from loading the test-report plugin he keeps in `~/.claude/skills/`. He needs it for a demo this afternoon and wants it available to use regularly afterward.

When managed settings block a skills-directory plugin, meaning a plugin folder under `~/.claude/skills/` or a project's `.claude/skills/`, there are two ways to load the whole plugin. The lasting route is to add it to a marketplace the organization allows and install it from there.

For the demo, Omar can load it for one session by starting `claude` from his shell with `--plugin-dir` and the folder's path:

```bash
claude --plugin-dir ~/.claude/skills/test-report
```

The plugin then has an id ending in `@inline` and lasts for that session only. This works unless his administrator has also turned off the `--plugin-dir` flag.